**Rules that accompany `claude-logo.svg`**

`claude-logo.svg` supplies the Claude logo when a sign-in or Linked billing button for Claude Platform OAuth (beta) is drawn without HTML, as in a mobile or desktop app. The file is an SVG with `viewBox="0 0 24 24"` and one path filled with `#D97757`. The native button must use the web button's colors and sizes. If it's resized, the sizes scale together, apart from the border and the focus outline. The app also hides the logo from screen readers, because the words on the button already name it.